**Briefing: the MCP Apps plugin on the Claude marketplace**

MCP Apps is a plugin listed on the Claude marketplace at claude.com/marketplace/plugins/mcp-apps. It carries the "Anthropic verified" label, and its listing describes it in one line as a "Claude Code skill for building MCP Apps with interactive UIs." UI is short for user interface, so the apps in question are ones that have an interface a person can interact with.

The name does two jobs, and it helps to keep them apart. "MCP Apps" is the title of the plugin, and it is also the name for the kind of app that the plugin helps a developer build. A third use appears in the name of the toolkit involved, the MCP Apps SDK, where SDK stands for software development kit.

As for contents, the listing says the plugin supplies "Skills for creating MCP Apps with the MCP Apps SDK." Taken together, the two descriptions name Claude Code as the product the skill is made for, the MCP Apps SDK as the kit that the apps are created with, and MCP Apps with interactive UIs as the result. The marketplace page has shown an install count of 2,088 for the plugin.